**Reading a refusal that mentions a "shared checkout"**

Marcus builds internal tools and has Claude working in its own worktree, apart from his main checkout. A shell command comes back refused, and the text mentions a "shared checkout", a term he has never used for his project.

This refusal comes from Claude Code's worktree isolation checks. In a session isolated in a worktree, they can refuse Bash, PowerShell, or Monitor commands. The message is recognizable by the words `is isolated in the worktree <path>, but`, followed by the reason. "Shared checkout" is the message's name for the main checkout. One example begins:

```text
This session is isolated in the worktree /path/to/worktree, but this command runs git outside it, in the shared checkout or another worktree (/path/to/main-checkout).
```

Marcus should read the part after `but`. When it says the command would run in the main checkout or points git there, he needs to do nothing.